**/security-review for GitHub Actions workflows**

A `/security-review` slash command in Claude Code can be configured to audit GitHub Actions workflows, according to Anthropic's guide "Scaling agentic coding across your organization". Set up this way, the command looks for security vulnerabilities in the workflows by checking them against the policies that the team has defined in its CLAUDE.md files, the files Claude Code can reference for explicit security rules.